**Q: First PR to anthropic-sdk-typescript here. Any naming habits I should pick up before I name my options and functions?**

The style notes in the CLAUDE.md of anthropics/anthropic-sdk-typescript give three.

"Middleware" is never pluralized. A list of them is still `middleware`, as in the client's `middleware` option and in `applyMiddleware`, and `middlewares` is not used.

Names use API terms, such as `tool`, `input_schema`, and `run`.

A factory for a versioned tool takes a date suffix. The guide's example is `betaAgentToolset20260401`, where `20260401` is the date suffix.